Two 403 errors turn up in one afternoon for a birdwatching log assistant built on Claude Managed Agents (beta, header `managed-agents-2026-04-01`). Both come from code in a cloud sandbox with `limited` networking, and the developer assumes one fix will cover both.

The message text shows that they differ. The first names a blocked host, the site with migration maps, so she checks which hosts the environment allows. The second reads `Requests sent from a sandbox with restricted network access are not allowed to create, change or delete memory stores or memories.` That message belongs to the Claude API's restrictions on `limited` sandboxes, and adding hostnames to `allowed_hosts` has no effect on it. The call that produced it has to be moved out of the sandbox.